A customer success director, Ingrid, is drafting a request for a morning summary of her team's Slack channel. A retelling of yesterday's conversation would be pleasant to read, but her real problem is questions that sit unanswered because everyone assumes another person will reply.

In a scheduled Claude Tag rollup, meaning a recurring summary that Claude posts each morning, the wording that addresses this is "waiting on someone." Including that phrase makes the rollup surface actions, not just a recap of the previous day. Ingrid posts the full prompt in a channel Claude is in:

```text
@Claude every weekday at 9am, post a summary of open threads in this channel and anything that looks like it's waiting on someone.
```

Each weekday's post then covers the open threads and also calls out items that appear to need a response from somebody.